"Why isn't one call enough?" asks the founder of a drone photography service, whose assistant should say whether the weather allows a shoot. The lookup code lives on the company's server, and a single request to Claude yields no answer about the weather.

A function that runs in the developer's application is a client tool, and calling it through the Claude Messages API is a round trip of two requests:

1. The first request defines the tool, for example `get_weather`, and the response carries a `tool_use` block with arguments like `{"location": "San Francisco, CA"}`.
2. The application runs the lookup itself.
3. The second request delivers the output, such as "15 degrees Celsius, partly cloudy", in a `tool_result` block.

Claude then writes the final answer from that result. The SDK's tool runner can handle this exchange automatically if the founder prefers not to write it.